**How to check Resumable Messages support when moving from Microsoft Foundry (hosted on Azure) to Claude Platform on AWS**

With Resumable Messages, a long Claude response can stop, return a resumption token, and continue in another request. Both platforms offer it in beta for the Messages API, but their model lists differ.

1. **Confirm that your current model carries over.** Microsoft Foundry (hosted on Azure) supports seven models for the feature: Claude Opus 5.5, Claude Opus 5, Claude Opus 4.8, Claude Sonnet 5.6, Claude Sonnet 5.5, Claude Sonnet 5 and Claude Haiku 5.5. All seven are also on the Claude Platform on AWS list.

2. **Note what the move adds.** Claude Platform on AWS supports four more, for eleven in total: Claude Fable 5.2, Claude Fable 5.1, Claude Fable 5 and Claude Opus 5.6. The Azure-hosted Foundry list has no Fable model and no Opus 5.6.

3. **Don't plan on Mythos.** No Claude Mythos model is listed for the feature on either of these two platforms.

4. **Pick the AWS destination by name.** If you use Claude Sonnet 5.6 or want Claude Opus 5.6, Claude Platform on AWS is the one AWS option that lists them. Amazon Bedrock and Amazon Bedrock (bedrock-runtime) list neither.

5. **Keep the beta header.** A beta header opens access to experimental features and new model capabilities ahead of their arrival in the standard API. Resumable Messages require this one:

```
anthropic-beta: resumption-2026-10-08
```